**Commands that run outside Claude's sandbox in Claude Desktop's Code tab**

Commands that Claude runs in the Terminal panel of Claude Desktop's Code tab execute as the user and are not inside Claude's sandbox. Claude for Government allows them by default, with a limit: where **Allowed network hosts** or **Allowed workspace folders** restricts access, Claude can only read the panel in local sessions on macOS and Linux, starting with Claude Desktop 4.23118.0. They also stop when **Shell commands** is disabled. Administrators manage the ability through **Terminal panel tools** on the **Config** page.